**`platform` versus `application`: aren't both just Anthropic?**

*I'm mapping `tool_info.type` values for our Inference hooks policy and these two look redundant.*

They describe different runners. In tool call frames sent to your AI security server by Inference hooks (Claude Enterprise only), the values mean:

- `"platform"`: the Claude API runs the tool while serving the request.
- `"application"`: Anthropic runs it as part of the application that made the request.
- `"third_party"`: it sits on a server Anthropic knows of, such as a connector or MCP server. Anthropic hasn't necessarily vetted that server.
- `"client"`: any other tool, usually one the calling application runs.

Leave room for a fifth case, since new values might appear. Answer an unrecognized one with a verdict instead of an error, and expect no other field alongside it.